T. Rowe Price, the global investment management firm, uses Claude in three areas of its investment process, according to the announcement it made with Anthropic on September 10, 2026. The areas are research, multi-step processes and tool building. Claude Cowork serves the first two, used by investment professionals and teams, while developers handle the third with Claude Code.